**I've been told that when an AI teammate takes a task in Asana, colleagues can follow along and even redirect it. Is that so?**

Yes. According to Anthropic's September 2026 article on Asana, when a task is assigned to an AI teammate, which is Asana's name for its AI agents, everyone can see that an agent is doing it and what it does. The agent posts its activity, including its research plan and the steps it took. Everyone with access to that task can then read what the agent did, leave comments, and steer it toward the result they want. The article likens this to the way agents in Slack post transparently in channels.